**Recipe: separating judgment from exact steps in an Agent Skill**

*Situation.* A custom Agent Skill, a directory whose `SKILL.md` gives Claude instructions, handles PDF forms. Some of its steps call for adapting to each document, and others have to run deterministically. The recipe applies on supported models such as `claude-sonnet-5-5`; on the Messages API, Skills also require the code execution tool.

*Step 1: sort the steps.* Mark each one as needing flexibility or needing reliability. Instructions suit the first group and code suits the second.

*Step 2: write the flexible parts as Markdown.* Specialized guidance and workflows that extend the main `SKILL.md` go into additional Markdown files, such as a form-filling guide in `FORMS.md` and a detailed API reference in `REFERENCE.md`.

*Step 3: turn the exact parts into scripts.* An executable such as `fill_form.py` or `validate.py` is a deterministic operation. Claude runs it using bash, and its code is not loaded into context.

```
pdf-processing/
  SKILL.md
  FORMS.md
  REFERENCE.md
  scripts/
    fill_form.py
```

*Step 4: mention each file in the instructions.* Claude accesses bundled files only when they are referenced.

*Why step 3 also saves tokens.* Having Claude generate validation code in the middle of a task is far less efficient than shipping that code. With a bundled `validate_form.py`, the only tokens consumed are those of its result, for instance "Validation passed" or an error message describing the specific problem. The source of the script never enters the context window.